**Good eval scores, different behavior after release**

A support bot built on the Claude API scores well in its eval, but the eval script held its own copy of the model call with an older system prompt. The scores described that copy, silently, and not the shipped bot. Prevention has two parts: have the runner invoke the application's real entry point, and diff scaffolding, sampling parameters, model version, tool definitions and system prompt against what ships. The check is named "eval config matches production config."